The `k12-lesson-plan-creation` skill in anthropics/k12-teacher-skills still produces a math lesson when the Learning Commons Knowledge Graph, the connector that supplies academic standards, is not connected. In that case it has Claude draft from best knowledge and add a footer with this exact wording: "Generated without the Learning Commons Knowledge Graph. Standards and misconceptions reflect general best practice."